**Q: Where do internal-only classes go in anthropic-sdk-csharp?**

It depends on how widely the class is used. The CLAUDE.md contributor guide in the Anthropic C# SDK repository gives two locations.

Cross-cutting internals, meaning code that isn't tied to one feature, go in `Anthropic.Core`. That is both a namespace and a directory, `src/Anthropic/Core/`. The precedents to follow are `JsonNodes`, `LazySseBody` and `StreamedToolInput`.

Internals that serve just one feature stay next to that feature, in an internal sub-folder and sub-namespace. `Helpers/Fallbacks/*` is the example of this layout.

Neither kind should be added directly to `Anthropic.Helpers`, which is the curated helper surface that users import.